**Q: Typical use cases for the Jetpost plugin?**

Jetpost's listing in the Claude marketplace recommends the shared-inbox plugin for these kinds of work:

- daily standups and status updates
- meeting notes
- project briefs
- research write-ups
- client updates
- team announcements
- AI handoffs between Claude, ChatGPT and other assistants

The listing introduces them with the words "Great for," so they are its own recommendations. They fit the features it describes, which include messaging teammates from the chat, emailing notes to people without an account, and turning conversations into formatted docs.